**Fifty accepted messages**

Fifty is the largest number of accepted messages that a Claude Code session will queue for Claude to read when other sessions write to it. The number concerns the receiving session and counts messages that were accepted. It exists as part of Claude Code's throttling of message loops between sessions. The feature with this 50-message queue is cross-session messaging, available from Claude Code v2.1.224 on macOS, Linux and WSL 2 and from v2.1.234 on native Windows.